**Claude Desktop: setting up an ongoing filing system**

A file-organizing task in Claude Desktop can go further than a single cleanup. The user can ask Claude to set up folder conventions that they can maintain themselves, which keeps things tidy going forward. A follow-up prompt for this reads: "Set up a Downloads folder too, and show me a simple system for where new files should go so this doesn't pile up again." The request is made by continuing the conversation after the desktop has been sorted.